**Q: I keep seeing "Claude Mythos" mentioned. Can I just call it with my regular account?**

Only if your organization has been verified. Claude Mythos 5.2, Claude Mythos 5.1 and Claude Mythos 5 have limited availability: they're open solely to organizations verified through Anthropic's verification programs, the Cyber Verification Program being one example. To ask for access, apply to whichever program covers your use case.

All three Mythos versions offer a 1M-token context window and up to 128K output tokens. Claude Mythos 5.2 is priced at $8 per million input tokens and $40 per million output tokens. Claude Mythos 5.1 and Claude Mythos 5 each cost $10 per million input tokens and $50 per million output tokens.